D&B Hoovers, a Claude marketplace connector that supplies D&B commercial intelligence, includes these seven among its 24 listed tools: `BomboraIntentTool`, `VisitorIntelligenceTool`, `NewsAndTriggersTool`, `TechnologiesInUseTool`, `IndustryOverviewTool`, `ProximityTool` and `UCCFilingTool`. They appear on the same list as company and contact tools such as `CompanySearchTool` and `ContactSearchTool`.